The static-types exception is one of three cases in which the Anthropic Python SDK departs from strict Semantic Versioning (SemVer). Under it, a backward-incompatible change may be released as a minor version of the `anthropic` package, provided two conditions hold. The change has to be confined to static types, the type information that is checked without running the program, and it must not break what the code does at runtime.